**I've got the Claude SDK's OpenTelemetry tracing on and just added a telemetry destination in the Console. What should a tool-runner trace look like now?**

Your own span sits at the root and contains the SDK's INTERNAL `anthropic.messages.tool_runner` span. Under that, each request the loop sends is an SDK CLIENT span named `anthropic.messages.create`, whose child is a SERVER span of the same name from the Claude API. The SERVER span holds INTERNAL steps: one `anthropic.model_request` per model run, plus server-tool spans such as `anthropic.tool_use web_search`.

The API finds its parent through the `traceparent` header that the SDK adds to each request. API spans go to the destination (your backend's registered OTLP endpoint) and are available on the Claude API only. Both halves are in beta, so names and attributes can change between versions.